# Limiting a hook to certain tools, or to none in particular

Suppose a Claude Code hook should react to shell commands and ignore other tools. Writing `"Bash"` as the group's filter achieves that on a `PreToolUse` hook: Bash tool calls and Monitor commands activate the group, since the filter is tested against the tool name. The opposite goal, a group that wakes up on every occurrence of the event, needs either `"*"` or no filter at all. In both cases the field that controls the behavior is `matcher`.

```json
"matcher": "*"
```